A graduate student has a working Python script for speech transcription and wants it running on Cerebrium so that her lab's web app can call it. She expects several steps: writing the settings, picking a machine and a location, publishing the code, and testing calls to it. She wonders if each step needs a separate helper in Claude.

One skill is meant to cover them all. The `cerebrium` skill, part of the Cerebrium Skills plugin in the Claude marketplace, is described with the words "Use for any Cerebrium task." Its listed uses include deploying Python code to serverless GPU or CPU, writing or fixing `cerebrium.toml`, choosing hardware and regions, and calling deployed endpoints such as REST, streaming and WebSocket ones.

Each of her steps appears on that list. She gets the skill by adding the plugin from claude.com/marketplace/plugins/cerebrium-skills.